Approving or refusing a tool call in Claude Managed Agents (beta) takes one event shape for all three kinds of tool. Custom, built-in and MCP calls in the `ask` state are each answered by the TypeScript reference loop with the call event's `id` in `tool_use_id` and a `result` of `"allow"` or `"deny"`. Even a custom tool call is named through `tool_use_id` here. The event type is `user.tool_confirmation`:

```typescript
{ type: "user.tool_confirmation", tool_use_id: call.id, result: approved ? "allow" : "deny" }
```